**Q: We want Claude Mythos Preview to go straight to the answer for a simple lookup task. What's the closest we can get?**

You can lower effort, but you can't remove thinking. Claude Mythos Preview always thinks, and a Claude API request that sends it `"thinking": {"type": "disabled"}` comes back as a 400 `invalid_request_error`. Omit the `thinking` parameter and choose a lower value for `output_config.effort`, for example:

```json
{"output_config": {"effort": "low"}}
```

Swapping in `"between_tools"` won't help either, since only Claude Sonnet 5.5 accepts that value. When an answer with no up-front thinking is a firm requirement, use a model that can turn thinking off, such as Claude Opus 5 or Claude Haiku 5.5 with `"disabled"` at `high` effort or lower.